# A conversation about an MCP server that keeps asking for approval

**Junior developer:** My Claude Managed Agents agent on the Claude API stops at every GitHub tool call, and I never set a permission policy. The agent toolset runs freely.

**Mentor:** Those are the defaults in the beta API. The agent toolset and custom tools start at `always_allow`, so their calls run unchecked. MCP toolsets start at `always_ask`, so each call waits for you. On Amazon Bedrock you would see something else: an agent toolset or MCP toolset sent without a policy gets `auto`, or `always_ask` where `auto` isn't available.

**Junior developer:** How do I drop the confirmations?

**Mentor:** Do you trust the server? Use `always_allow` only if you do. The policy on an `mcp_toolset` entry extends to tools that the server adds later. In Python it looks like this:

```python
agent = client.beta.agents.create(
    name="Dev Assistant",
    model="claude-opus-5-6",
    mcp_servers=[
        {"type": "url", "name": "github", "url": "https://mcp.example.com/github"},
    ],
    tools=[
        {"type": "agent_toolset_20260401"},
        {
            "type": "mcp_toolset",
            "mcp_server_name": "github",
            "default_config": {
                "permission_policy": {"type": "always_allow"},
            },
        },
    ],
)
```

**Junior developer:** Is there an option between asking every time and never checking?

**Mentor:** That is `auto`, the policy to use for most tools. The server determines whether to allow a call, deny it, or ask you, and on Anthropic-hosted Claude Managed Agents those checks aren't billed.

**Junior developer:** Then `auto` would do for tools that my lead wants to sign off on?

**Mentor:** No, because `auto` can run a call without approval. When a person must approve each call, keep `always_ask`.